`idmp-dashboard` is the dashboard skill included in the IDMP Plugin, a TDengine IDMP plugin offered in the Claude plugin marketplace. It lists dashboards, reads their details, updates layout and order, and templates stable dashboards. The skill is also described as keeping the dashboard lifecycle separate from the panel lifecycle.